**The review-reputation gotchas file**

`small-business/skills/review-reputation/reference/gotchas.md` is a reference file for the review-reputation skill in Anthropic's Small Business plugin, kept in the GitHub repository anthropics/knowledge-work-plugins. It lists common mistakes, each under a heading that begins with "Gotcha". An entry opens with a "Why it matters" explanation and then sets a bad approach against a good one. Topics include posting review responses without approval, blending ratings across platforms and PayPal rate limits on dispute queries.